**Q: We've wired up plenty of integrations before, and I'd rather not juggle one connection for docs and another for API calls. My understanding is that AWS MCP puts everything in one place. Is that right, and what do we get for monitoring and access control?**

That's right. According to its Claude marketplace listing, the AWS MCP Server (shown there as "AWS MCP") makes all of its capabilities available through a single endpoint. That covers documentation search, service information, AWS API calls, sandboxed Python scripts and curated skills. The endpoint comes with CloudWatch metrics and with IAM-based access controls. IAM also appears in authentication, since agents use your existing IAM credentials to execute API calls, run scripts or follow skills.